Until you configure them, a self-hosted Claude Managed Agents server sends nothing to an OpenTelemetry collector, a single sign-on identity provider, a secret manager, or a key management service. Configuring a secret manager or key management service also adds the services that issue the server's credential for it. Git traffic for session repositories goes to allowed Git hosts, MCP traffic to allowed MCP servers, and OAuth traffic to listed authorization servers. Along with the database, model-related services, token endpoints, and any other service you configure, these make up the server's list of destinations.